A banner reading "This site is blocked by your organization's policy" shows up in Claude Cowork's built-in browser (in the Claude Desktop app) when a user types a blocked address by hand. The page still loads, but Claude's tools are turned off there. This behavior comes from the organization's Claude in Chrome allowlist and blocklist on Team and Enterprise plans, which restrict where Claude itself can navigate and act.